**Worked example: brand discovery with only Notion connected**

Suppose a marketer uses Tribe AI's Brand Voice plugin in Claude Cowork, has connected Notion and nothing else, and asks, "do we have a style guide". That phrase is one of the requests named in the description of the plugin's discover-brand skill, alongside "find our style guide", "where are our brand docs", "audit brand content", "discover brand materials", "discover brand voice" and "find brand assets".

Notion counts as a document platform, meaning a place where brand guidelines and style guides live, so discovery can go ahead. The setup does meet the conditions of two of the skill's warn-but-proceed rules.

First, Google Drive, Microsoft 365 and Box are all unconnected. For that case the skill has Claude say that brand documents frequently live on these primary file storage platforms and that results may have significant gaps, and suggest connecting Google Drive or SharePoint.

Second, a single platform is connected in total. The matching warning says that discovery works best with 2+ platforms for cross-source validation and that single-platform results will have lower confidence scores.

With the scope confirmed, the skill tells Claude to hand the search to the discover-brand agent by launching it through the Task tool. The handoff carries the company name, the enabled platforms (here only Notion), the search depth and any known URLs or locations to check first, such as a Notion page the marketer pointed out.

The agent comes back with a discovery report, which Claude is to present with a summary in four parts: how many sources were found and analyzed in total, the key brand elements discovered, any conflicts between sources, and the open questions that need team input.